Outbound network limits come first when deciding whether Claude may run scripts in a webpage. Any destination the browser can connect to is a destination a script can send page content to. With the beta browser toolset in Anthropic's Python or TypeScript SDK, the condition is therefore that egress rules allow connections only to the hosts required by the task. Until the browser's network meets that condition, don't turn on the `javascript_exec` member.